Thirty days of data retention is a condition of using certain models on Claude Models on Google Cloud (Google managed). How you satisfy it depends on the model: Claude Opus 5.6 calls for switching on data sharing, while the others are enabled through the steps on each model's own Google Cloud page. Zero data retention lifts the condition only for those who qualify, a question to put to your account team. The models subject to this rule are called Covered Models.